A cloud architect's company already runs on Amazon Web Services (AWS). Before proposing an AI assistant for customers, he wants to know whether a large consumer product has reached Anthropic's models through AWS, and who took part in the work.

Intuit took that route. It worked closely with Anthropic and AWS to integrate Claude via Amazon Bedrock into its AI financial assistant, which is named Intuit Assist for TurboTax. The aim was to further boost the confidence of people filing their taxes.

According to Anthropic's case study, Intuit brought its years of domain expertise, a robust data set and its proprietary tax knowledge engine to the project. The architect can describe the arrangement as three parties, Intuit, Anthropic and AWS, with Amazon Bedrock as the way Claude was integrated.